# Architecture decision record: cache setting for a drafting agent that waits on an editor

**Status:** accepted. **Model:** Claude Sonnet 5.5 on the Messages API.

**Situation.** The agent writes one chapter revision per turn, then waits while an editor reads it. Every gap between requests exceeds 6 minutes, and many are far longer. A prompt cache entry with the 5-minute duration would expire in each gap.

**Options.**
1. Use the 1-hour cache duration, which has a higher write price.
2. Keep the 5-minute duration and send keep-alive requests, small requests with `max_tokens: 1` that refresh the entry.

**Evidence on cost.** Anthropic's triage measurement on Claude Sonnet 5.5 (September 24, 2026) covered a pause before every turn. Keep-alive lost, and it lost by more as pauses grew. These figures compare each keep-alive session with its own tokens re-billed at 1-hour prices:

| Pause before every turn | Extra cost of keep-alive |
| --- | --- |
| 6 minutes | 7% |
| 20 minutes | 9% to 10% |
| 45 minutes | 66% to 73% |

Compared run by run with real 1-hour sessions, the 45-minute penalty was 64% to 80%.

**Evidence on fragility.** The 6-minute row omits a run where 2 of 39 keep-alive requests timed out. The cache expired ahead of those two turns, so the session wrote 214,000 tokens to the cache while the other two runs wrote 80,000 to 85,000. It cost 38% more than that run's 1-hour session.

**Evidence on speed.** On the 1-hour setting, the turn after a pause kept its warm-cache latency. That result was measured on Claude Sonnet 5 and Claude Opus 5, so we will check latency ourselves on Claude Sonnet 5.5.

**Decision.** Use the 1-hour duration and build no keep-alive scheduler.